Five minutes is the default time a Zoom RTMS (Real-Time Media Streams) bot waits for its webhook, 15 seconds is how long it allows for a pong, and 5 seconds is the gap between keep-alive pings. The ping interval cannot drop below 3 seconds, because `loadConfig()` wraps it in `Math.max(..., 3000)`. The RTMS bot guide in the partner-built Zoom plugin, in Anthropic's knowledge-work-plugins repository, names these settings as follows:

```javascript
keepalive_interval_ms: 5000,         // Send ping every 5s (default: 5s, min: 3s)
keepalive_timeout_ms: 15000,         // Expect pong within 15s (default: 15s)
webhook_wait_timeout_ms: 300000      // Wait 5min for webhook (default: 5min)
```